AI Producer by OpusClip is a plugin listed in the Claude marketplace, at claude.com/marketplace/plugins/ai-producer-by-opusclip. Its listing describes it as a way to "Create an editable talking-head video in chat." A talking-head video is one built around a person speaking on camera. With this plugin the video is made through the chat conversation, and the result is described as editable.